The session viewer and the offline review job answer different monitoring questions in Claude Managed Agents (beta). The session viewer, part of Claude Console, is where you see what an agent did in a session. The offline review job is optional and is run by you. It reads each session's events and flags behavior beyond what you granted the agent.